**One marketplace entry through a bump-plugin-shas run, in order**

The `bump-plugin-shas` action in `anthropics/claude-plugins-community` keeps the pinned commits of external plugins in `marketplace.json` current. A single entry passes through these stages.

1. **Input check.** Before the entry's `url` or `path` reaches a shell, the action validates both against the host allowlist and the metacharacter blocklist. These values are contributor-controlled, and the posture matches step 30 of the `validate-plugins` action.
2. **Target lookup.** The action resolves the upstream target, which is `git ls-remote <url> HEAD` by default, or the commit of the latest published GitHub release for entries flagged `releases-only`. It compares that commit with the pinned `sha`.
3. **Clone.** A stale entry, within the `max-bumps` cap (default `20`), is cloned at the new SHA. The destination path comes from the entry's index; the plugin's name is never used for it. Every shell interpolation along the way is quoted with `--` markers.
4. **Validation.** The action runs `claude plugin validate` on the clone. An entry that passes is updated in `marketplace.json`, and an entry that fails is skipped and listed in the run summary.
5. **Pull request.** All passing bumps are committed to `pr-branch` and pushed, and one pull request is opened or updated.
6. **Reporting.** Updated entries are described by the `bumped` output, a JSON array whose objects carry `name`, `old_sha` and `new_sha`. The `skipped` output is a second JSON array, and its objects carry `name` and `reason`.